Five webhook-started sandbox providers in claude-quickstarts, the Cloudflare Containers demo among them, share one setup directory, so the agent and self-hosted environment are created a single time whichever provider gets deployed. The directory is `managed-agents/self-hosted-sandboxes/webhook-demo/`, holding `agents/webhook-demo.md` and `environments/webhook-demo.yaml`. Setup presents a plan for approval, creates both resources, and writes their IDs to `claude-lock.json`. An environment key is then minted separately in the Console (Environments -> the environment -> Keys). The command that creates the resources is `ant apply .`.